A QA engineer runs a Claude Code workflow whose script compares thousands of test results in one heavy loop. About half a minute into that loop, the workflow fails:

```
Script execution timed out after 30000ms without yielding
```

The figure of 30000ms is 30 seconds. A Claude Code workflow produces this error when part of its script runs for 30 seconds without awaiting anything, which is what the comparison loop does. The fix is to ask Claude to repair that specific part of the script. The engineer writes, "The workflow timed out without yielding. Find the part of the script that runs for 30 seconds without awaiting anything, and fix it."